**Q: Command to launch the MCP Inspector for a Python server?**

Activate your project's Python environment first (the project's README should have the exact activation command), then run:

```bash
mcp dev mcp_server.py
```

Here `mcp_server.py` is the file that holds your MCP server. The command starts a development server and gives you a local URL where the browser-based MCP Inspector, included with the Python MCP SDK, is available. One prerequisite to check: `mcp dev` now launches version 2 of the inspector, and that version needs Node.js 22.19 or later.